**Q: Is there some event that tells me how much a Managed Agents session has used so far, or do I have to add it all up myself?**

Claude Managed Agents (beta) emits `session.usage`, a periodic snapshot of the session's cumulative usage and tracked list cost. Its object type is `BetaManagedAgentsSessionUsageEvent`, and List Events returns it with the session's other events. Each snapshot has an `id`, a `processed_at` timestamp for when it was taken, and a `usage` object with the running totals. An optional `budget` field shows the session's configured budget at that moment, or null when the session has no budget. This request fetches only these snapshots, newest first:

```bash
curl -G https://api.anthropic.com/v1/sessions/$SESSION_ID/events \
    --data-urlencode 'types[]=session.usage' \
    --data-urlencode 'order=desc' \
    -H 'anthropic-version: 2026-10-21' \
    -H 'anthropic-beta: managed-agents-2026-04-01' \
    -H "Authorization: Bearer $ANTHROPIC_API_KEY"
```